# Threat Model: Skills Loaded from a Mounted Repository

**System under review.** A Claude Managed Agents (beta) session that mounts a GitHub repository with the `github_repository` resource. The platform scans the root `.claude/skills` directory at session start and makes each skill it finds available to the agent.

**Asset.** The agent's instructions. A repository skill is an instruction to the agent, which puts `.claude/skills/` inside the trust boundary.

**Who can alter it.** Anyone able to commit to the repository can add or edit skill content:

| Path in | Example |
|---|---|
| A contributor | Someone with commit access rewrites a `SKILL.md` |
| A merged external PR | A bug fix also adds a new skill directory |
| A compromised dependency | It changes files under `.claude/skills/` |

**Gap.** No review step stands between the commit and the agent. Whatever the checked-out repository holds at session start is loaded.

**Impact.** Injected text is more than words once the session has tools. With `bash` the agent executes shell commands, and with `web_fetch` it fetches content from URLs, so planted instructions have real capability. A bare `{ "type": "agent_toolset_20260401" }` entry enables all eight built-in tools, including these two.

**Controls.**
1. Mount only repositories that you trust.
2. Audit `.claude/skills/` before mounting any repository that has external contributors.
3. Start with `web_fetch` and `web_search` disabled, and enable one only when the job needs it.

**Scope.** This model covers cloud sandboxes only. Self-hosted sandboxes don't support `github_repository` resources, so an agent running in one cannot load repository skills at all.